A restaurant-booking assistant receives one Claude reply that asks to check availability at three restaurants. Two lookups succeed and the third times out. The developer's code drops the failure and answers only the two that worked.

The Claude API expects an answer to every call. The `user` message that follows a tool-calling turn has to hold one `tool_result` block for each `tool_use` block in the assistant's content, and a failed tool is no exception. Three calls mean three results. For the timed-out lookup, the code sends a block that points at that call's `id` through `tool_use_id` and flags the failure:

```json
{
  "type": "tool_result",
  "tool_use_id": "toolu_01",
  "content": "ConnectionError: the booking service is not available",
  "is_error": true
}
```

This block goes in the same message as the two successful results.